A vendor of contract review software deploys to whichever cloud each client prefers, and its developer wants to know where prompt size can be checked ahead of sending.

Claude's token counting feature, which reports the tokens in a message before it is sent, is stable on all of these platforms:

- Claude API
- Amazon Bedrock
- Amazon Bedrock (bedrock-runtime), through Amazon Bedrock's `CountTokens` API
- Claude Platform on AWS
- Claude Models on Google Cloud, both Anthropic managed and Google managed
- Microsoft Foundry

On the Claude API, all active models support it, so the vendor can switch between, say, `claude-opus-5-6` and `claude-sonnet-5-6` and keep the check. That all-models statement is specific to the Claude API. The bedrock-runtime deployment is the one to plan for separately, because counting there goes through Amazon Bedrock's own `CountTokens` API.